A user's own MCP servers can stop loading partway through a session when an administrator's `managed-mcp.json` arrives during that session. Since version 0.3.326, the Claude Agent SDK for TypeScript has reported this event with a warning. An application that wants to recognize it should watch for a message of the kind `system/informational` and check whether its tag is `managed_mcp_arrived`.